Seeing the words "key" and "disabled" in an error, a developer at a film post-production house asked for a fresh API credential. Her color-grading plugin would not upload, and plugin descriptions in her tooling had gone blank.

The key named in `cmek_key_disabled` and `cmek_key_network_blocked` is the organization's customer-managed encryption key, which is a different thing from the Enterprise Admin API key that authenticates her requests. The Plugins API for Claude Enterprise returns these `400` codes while the encryption key is unavailable, and it returns `display_name`, `description`, `manifest_version`, `release_notes`, and `components` as `null` for the same reason. Her two symptoms share one cause and one remedy: restore the encryption key. Doing so clears all of the outage's effects, including the failing uploads, archive downloads, served-version changes, and library marketplace deletes, as well as the `null` fields.